An engineering director shared a Claude skill with her department's group, yet a technician says he can't reach it. He belongs to a smaller team that the company's identity provider lists inside the department's group. She also wants to know what happens when people join or leave.

On Claude Enterprise, skill sharing with groups (a beta announced on August 13, 2026) uses the groups the organization already has. Only direct members of a group count. Nested groups from the identity provider, meaning groups placed inside other groups, are ignored. The technician is in the department only through his nested team, so the share doesn't include him.

Access follows each group's membership as it changes. If the technician becomes a direct member of the department's group, he gets access to the shared skill, and someone who leaves the group no longer has access through it.